A product counsel named Devendra likes to have his files open before starting any onboarding. He asks a teammate which papers he should gather before setting up the team's new privacy tool.

Three documents answer his question. The `cold-start-interview` skill of the privacy-legal plugin, part of Anthropic's claude-for-legal repository on GitHub, has Claude announce in its opening that it will ask to see the company's privacy policy, its standard DPA (data processing agreement), and one PIA (privacy impact assessment) that the user thinks is good. The scripted reasoning is direct: "I'll learn more from those than from anything you tell me."

From these seed documents the skill extracts policy commitments, DPA positions and PIA structure. Devendra can paste the contents, share a file path or URL, or say "skip for now," in which case the gap is flagged in his practice profile.